**Some of my Claude Code plugins are in the marketplace folder and one has its own GitHub repo. Do I have to copy that one in?**

You don't. Each entry in `marketplace.json` has its own `source`, which tells Claude Code where to fetch that one plugin, and you choose it by where the files are stored. A relative path fits a plugin inside the marketplace directory itself. A `github` source fits a plugin that is a GitHub repository of its own.

```json
"source": "./plugins/my-first-plugin"
```

```json
"source": { "source": "github", "repo": "your-org/my-first-plugin" }
```

Claude Code first fetches a `github` source when the plugin is installed, so a wrong `repo` value appears at install time, not during `claude plugin validate`.